**Our old TypeScript code sends the `files-api-2025-04-14` beta header to Claude's Files API. Do I still need it for listing and deleting files?**

No. The Claude Files API is out of beta, so listing, retrieving metadata, deleting and downloading are all done on `client.files` with no beta header. The condition is the SDK version: you need the Anthropic TypeScript SDK at 0.119.0 or later, so upgrade first if your project is pinned to something older.

```typescript
import Anthropic from "@anthropic-ai/sdk";

const client = new Anthropic();

const meta = await client.files.retrieveMetadata("file_011CNha8iCJcU1wXNR6q4V8w");
await client.files.delete("file_011CNha8iCJcU1wXNR6q4V8w");
```

Neither call mentions `files-api-2025-04-14`, and the same goes for `client.files.list()` and `client.files.download(fileId)`.